User profiles on Claude Platform identify the end customers a developer's platform serves. They let Anthropic distinguish one end customer's traffic from the platform's own traffic and from the traffic of its other end customers, so a restriction or a ban can apply to a single profile. You include the profile's ID on every request you make for that end customer. A profile has to exist before you can create a Verification Portal enrollment link for it.